Last-value parsing pulls prompt-requested JSON out of a Claude Sonnet 5.5 reply. Use only `text` blocks, and fail any response whose `stop_reason` is `"max_tokens"`. This Python function tries each `{` or `[`, jumps past every parsed value so nested ones aren't counted, and keeps the final one:

```python
import json

def last_json_value(text):
    decoder = json.JSONDecoder()
    found, i = None, 0
    while i < len(text):
        if text[i] in "{[":
            try:
                found, i = decoder.raw_decode(text, i)
                continue
            except json.JSONDecodeError:
                pass
        i += 1
    return found
```

Verify the expected fields and retry once if they're absent. In testing, nearly every response became usable, with accuracy unchanged.